**Q: I'm sketching the architecture for a Claude service with several handlers. What sits in front of them, and how does it decide where input goes?**

In a routing workflow, a component called the router sits in front. User input reaches the router first, and the router categorizes the request using an initial Claude call. Based on the category that call produces, the input gets forwarded to one specific processing pipeline.

The order is therefore user input, router, Claude categorization call, then the selected pipeline. Your handlers are those pipelines, and each of them can have its own workflow, prompts or tools optimized for the category it serves.